**How to prepare and review customer interviews with Claude**

"The Founder's Playbook: Building an AI-Native Startup," a guide from Anthropic, describes customer discovery as talking to potential users to test a problem hypothesis before building. Its Idea stage chapter recommends these steps for the interviews.

1. **Count your personas.** A persona is a type of person who experiences the problem. If your hypothesis involves more than one, the guide says Claude can design a separate question set for each. A finance manager and a CFO relate to the same problem differently, and one shared interview framework will flatten that distinction.

2. **Write the first draft yourself.** Draft the questions by hand, then give them to Claude for an audit. Ask it to flag any question that is leading, future-facing, too broad, or likely to draw a socially desirable answer rather than an honest one.

3. **Prepare for deflection.** Have Claude suggest a follow-up probe for the two or three moments in the interview where a respondent is most likely to deflect.

4. **Debrief after each conversation.** Feed Claude your notes and ask what confirmed the hypothesis, what challenged it, and what was genuinely surprising.

5. **Check the balance after every five interviews.** Direct Claude Cowork, the Claude workspace for research and finished documents built from your files, to synthesize the notes into two lists. One holds the evidence that supports the hypothesis, and the other holds the evidence that challenges it. If the first list is significantly longer, ask Claude whether the asymmetry reflects what is actually in the data or what you were hoping to find.